While copying his settings to a new laptop, Paolo finds a line in `~/.claude/keybindings.json` that binds a key to `diff:viewDetails`. The name isn't among the current diff actions he knows, and he suspects the shortcut for opening a changed file has stopped working.

It still works. The line concerns Claude Code's earlier diff viewer, which `/diff` opens outside fullscreen rendering after the `cc-plugin-diff` mod is disabled in `/plugin`. Before v2.1.283, the viewer's file list ignored `Select` bindings, and `Enter` opened the selected file's diff through the separate `diff:viewDetails` action.

The file list now responds to the Select actions used by generic lists, and `Enter` opens a diff through `select:accept`. An existing `diff:viewDetails` binding keeps working in the file list as `select:accept`. Paolo can leave the line alone or bind `select:accept` in a `DiffDialog` block.